Where did the function call go? A ski resort's lift-status assistant prints only the first piece of each reply, so its developer sees a friendly sentence and assumes nothing was requested.

In the Claude API, a message's content is an array that can hold `text`, `image`, `tool_use` and `tool_result` blocks. Claude's requests to run a tool are `tool_use` blocks, and they sit inside `assistant` messages beside its generated content:

```json
{
  "model": "claude-opus-5-6",
  "stop_reason": "tool_use",
  "role": "assistant",
  "content": [
    { "type": "text", "text": "Let me look at that lift." },
    {
      "type": "tool_use",
      "id": "toolu_01",
      "name": "get_lift_status",
      "input": { "lift": "Summit Express" }
    }
  ]
}
```

The fix is to walk the whole array. For every `tool_use` block, the code runs the tool given in `name` with the block's `input`. The matching `tool_result` blocks go back in a `user` message.